Matching against Anthropic's zero data retention (ZDR) eligibility list gives one of three results for each customer ("end customer") of a company on Claude Platform. If the domain matches, the end customer is eligible when the legal name on the list is the company that has the agreement with you, and otherwise is not eligible through the list. If only the legal name matches, eligibility follows once you verify that it's that same company. If nothing matches, the list doesn't make them eligible. Apply any criteria that Anthropic approved in writing, and check again when a new version is published.